**Q: Zoom API codes 1001 and 300: what wording does the Zoom plugin suggest showing end users?**

Both codes appear in `getUserFriendlyError`, an example function from the REST API common-errors reference of the partner-built Zoom plugin (anthropics/knowledge-work-plugins). The function translates the numeric `code` in a Zoom error response into a sentence that a user can act on. Code 1001 becomes "User not found. Please check the email address." Code 300 becomes "Invalid request. Please check your input." This excerpt shows only those two entries:

```javascript
function getUserFriendlyError(error) {
  const errorMap = {
    1001: 'User not found. Please check the email address.',
    300: 'Invalid request. Please check your input.'
  };

  return errorMap[error.code] || 'An unexpected error occurred. Please try again.';
}
```

The same reference also lists code 300 for a 404 "Meeting not found" response, which this mapping would show as an invalid request.